A meeting-notes assistant replaces old transcript chunks with shorter versions as conversations grow. The team is evaluating Claude Opus 5.6 and Claude Sonnet 5.6, and hopes that its long-standing account will be spared stricter handling of such rewrites.

No account is exempt. Both models apply the preserved-thinking prefix check to every account, as Claude Fable 5.2 and Claude Mythos 5.2 do. The check runs when a `thinking` block is replayed and asks whether the conversation before that block matches what its `signature` recorded. Swapping an earlier transcript chunk for a shorter one changes that conversation, so blocks produced after it fail. For Claude Opus 5.6 and Claude Sonnet 5.6 this rule is documented but hasn't yet been observed directly.

The practical step before migrating is to make the history append-only: new material goes after the existing messages, and earlier turns are resent unchanged.